**Q: My IAM admin is asking for the issuer and signing keys so our systems can trust Claude Tag. Where do I get those values?**

The console shows them for Federated agent access. You'll find the token issuer, the signing-key location, and your organization's **Subject prefix**, each with a copy button. The Subject prefix is the start of every token subject for your agents, in the form `wimse://identity.anthropic.com/org/<your organization ID>/agent/`. Hand these values to your cloud or gateway administrator, who uses them to trust Anthropic's issuer, verify signatures, and check that tokens belong to your organization. The setup page for each connection type (gateway, AWS role, Google Cloud identity, or authorization server) says where the values go.